**Which agent delegates, and with which tool**

Coordinating a research job and handing pieces of it to subagents (secondary agents that each do an assigned part) is the role of one agent in the Claude Agent SDK's Python research demo. That agent is equipped with the `Task` tool, through which a Researcher, for example, gets spawned. In the Multi-Agent Research System, the `research-agent` demo of the `anthropics/claude-agent-sdk-demos` repository, this coordinating role is named the Lead Agent.